**Publishing a new version of the Linear agent**

To get a new version of the agent behind the Linear × Claude Managed Agents bridge, change the file that defines it and then apply the change. The file is `agents/linear-assistant.md` in the `managed-agents/linear` directory of anthropics/claude-quickstarts. No directory arguments are passed for this step, and the `--yes` flag skips the confirmation prompt. The edit becomes a new agent version through one bare command of the `ant` CLI:

```bash
# after editing agents/linear-assistant.md
ant apply --yes
```